A project hosted on Railway involves more than code: it has services, environments and deployments, along with databases, object storage, networking and observability. All seven of these areas can be managed from Claude Code rather than handled separately. The Claude plugin marketplace entry that covers them is the Railway plugin, which is driven by natural-language requests to Claude.